**`2026-10-21` and the Anthropic PHP SDK**

`2026-10-21` is a Claude API version, and it first reaches PHP applications in version 1.0.0 of the Anthropic PHP SDK. No earlier release of the SDK uses it. The link exists because the SDK sends its requests with the API version that was current when its major version was released.